**`background: true` in Claude Code agent definitions**

`background: true` makes an agent always run as a background task. Claude Code agent definitions gained support for it in version 2.1.49 (February 19, 2026).

```
background: true
```

For stopping such work, version 2.1.49 added a Ctrl+F keybinding that killed background agents. The keybinding used a two-press confirmation.